Renée, an operations manager at a design studio on Claude Enterprise, needs to delete one leftover install rule on a company-owned add-on. It is a one-time job, and she doesn't want to set up a project or install a library for it.

A single curl command to the Remove Plugin Installation Setting endpoint of the Claude Plugins API does it:

```bash
curl https://api.anthropic.com/v1/organizations/plugins/$PLUGIN_ID/installation_settings/$TARGET \
    -X DELETE \
    -H 'anthropic-version: 2026-10-21' \
    -H "Authorization: Bearer $ANTHROPIC_API_KEY"
```

She sets `PLUGIN_ID` to the Plugin's ID, prefixed `plugin_`. `TARGET` is `organization` for the organization-wide setting, or an RBAC Group's ID, prefixed `rbac_group_`, for one group's setting. `ANTHROPIC_API_KEY` must hold an Admin API key with the `write:plugins` scope. A 200 response with the type `plugin_installation_setting_deleted` confirms the removal. A 404 comes back if the target holds no setting of its own or the Plugin is member-owned.